**Whose access does Claude use when a Slack member with no Claude account DMs it? I assumed it acts as that person.**

It acts as itself. In Claude Tag, a one-to-one DM session for a member without a Claude account runs as Claude's own identity, the way a channel session does. That differs from a member who has connected a Claude account, whose DMs run on their own account.

Two things decide what the session can reach. First, it gets the same bundles as a channel that member creates in that Slack workspace. Bundles are the admin-configured sets that include credentials, domain entries, repository grants, and plugins. Second, it has no personal connectors, because the member has no Claude account.